# Design note: structured `data` in MCP errors -32021 and -32022

An error handler in a Model Context Protocol (MCP) client can rely on typed `data` for two errors defined in specification version 2026-07-28. In both, the `error` object must carry `data` in a set shape.

## Protocol version rejected

`UnsupportedProtocolVersionError` has code -32022 and the constant `UNSUPPORTED_PROTOCOL_VERSION`. A server returns it when the request's protocol version is unknown to it or unsupported, which includes a known draft or experimental version that the server has decided not to implement. An HTTP response carrying it MUST have status `400 Bad Request`. Its `data` type is `{ supported: string[]; requested: string }`: the server's supported versions and the version the client requested.

```json
{
  "jsonrpc": "2.0",
  "id": 1,
  "error": {
    "code": -32022,
    "message": "Unsupported protocol version",
    "data": {"supported": ["2026-07-28", "2025-11-25"], "requested": "1900-01-01"}
  }
}
```

## Client capability not declared

`MissingRequiredClientCapabilityError` has code -32021 and applies when a request needs a capability that is absent from `clientCapabilities`. Its `data` type is `{ requiredCapabilities: ClientCapabilities }`, so the requirement arrives as an object keyed by capability, not as a list of strings.

```json
{
  "jsonrpc": "2.0",
  "id": 1,
  "error": {
    "code": -32021,
    "message": "Server requires the elicitation capability for this request",
    "data": {"requiredCapabilities": {"elicitation": {}}}
  }
}
```

## Handler design

Both errors use `400 Bad Request` over HTTP, so the status alone cannot tell them apart. The handler should branch on `error.code`. For -32022 it reads `error.data.supported` and `error.data.requested`, and for -32021 it reads `error.data.requiredCapabilities`.